To produce real evidence of product-market fit, a startup needs only the smallest and most focused iteration of its idea that real users can try, and the complete roadmap of features can wait. Turning an already validated problem into that kind of working product, one people will actually use, is the first goal that Anthropic's Founder's Playbook sets for the founder of an AI-native startup during the minimum viable product (MVP) stage.